# Retrieving a Skill Version as a Zip Archive in the Claude API

The Claude API organizes skills into versions, and the Download Skill Version Content endpoint returns the content of one such version. It belongs to the beta part of the Claude API reference. The request is an HTTP GET, and the result is a zip archive:

```
GET /v1/skills/{skill_id}/versions/{version}/content
```

Two placeholders in that path have to be filled in, and both are strings. The first, `skill_id`, says which skill is meant. The second, `version`, says which version of that skill should be downloaded.

## The skill identifier

`skill_id` is the unique identifier of the skill. The format and length of these IDs may change over time, so a program should pass the value along as it is and make no assumption about a fixed pattern or number of characters.

## The version identifier

What goes into `version` depends on the request's beta header. Ordinarily the value is the version ID. A request that carries the `skills-2025-10-02` beta header follows a different rule: it addresses versions by their Unix epoch timestamp, a string of digits such as `"1759178010641129"`.

| Request | Value of `version` |
|---|---|
| Without the `skills-2025-10-02` beta header | The version ID |
| With the `skills-2025-10-02` beta header | The version's Unix epoch timestamp |

Although a timestamp looks like a number, the parameter's type is string in both rows.